Two placements cover the time marker in a Claude API agent loop. At the very start, the `user` message holds the task, and the marker follows it as a separate text block. Later, once the newest `user` message returns tool results, the marker goes at the end of the final result's text with a blank line before it. No request is skipped, and the value is always whole seconds in square brackets, for example `[elapsed 252s]`. Anthropic measured this elapsed-time clock on Claude Opus 5.5, starting the count at the first token of the first response.